Elicitation is a feature that clients may offer to servers in the Model Context Protocol (MCP) specification, version 2026-07-28. It covers server requests for additional information from users. In MCP, a client is a connector within the host LLM application and a server is a service providing context and capabilities. Resources, Prompts and Tools are offered by servers, whereas Elicitation is offered by clients.